**Decision guide: does Revax fit a tax adviser's question?**

Revax is an AI tax research assistant that connects to Claude as an MCP (Model Context Protocol) listing in the Claude marketplace. Four checks help an adviser match it to a piece of work.

**1. Which country's tax is involved?** UK tax is Revax's core coverage. Ireland, the US, Australia, Canada and New Zealand are among the additional jurisdictions that it supports, and its listing advertises cited answers across 30+ jurisdictions.

**2. What is the topic?** Revax's listing invites any tax, accounting-compliance or HMRC-related question, HMRC being the UK tax authority. An adviser can ask about self-assessment or tax procedure, about R&D relief or stamp duty, or about payroll and NIC (National Insurance contributions). VAT, income tax, corporation tax, CGT (capital gains tax) and IHT (inheritance tax) are also on the list.

**3. Is full research needed, or something narrower?** An adviser who wants to find a document can use Revax's fast search across the connected knowledge base. One who wants to check an answer can retrieve the cited passages, a feature that Revax offers so that every claim can be verified. Someone returning to earlier work can open their own past research conversations.

**4. Which tools will Claude have?** The Revax MCP supplies seven: `research`, `get_research_progress`, `search_documents`, `get_excerpt`, `search_my_conversations`, `get_conversation` and `list_my_projects`.